To trim spending, the product owner of a recipe-scaling kitchen assistant proposes hiding the status line from free-tier users. The line shows what Claude Sonnet 5.6 has found and what it does next between tool calls.

Hiding it saves nothing. These notes are progress updates, and they are billed as output tokens whether the app shows them or not. The charge covers each note's full length, while the text that appears on screen is only a summary, so counting the visible words understates the cost. The choice to show the line can therefore rest on what users should see.

Display is a beta on the Messages API. A request sets `thinking.display` to `"updates"` and sends the beta `thinking-display-updates-2026-08-18`. By default, the thinking block that carries an update comes back empty.